**How to sign in to Microsoft Foundry from Claude Code with an Entra ID device code**

These steps apply when your organization set up in-app Entra ID sign-in in the Enterprise Admin Console, with **Entra ID sign-in flow** set to `device-code` or left empty. In-app sign-in is a second sign-in that Claude Code performs to your cloud provider.

1. Recognize the trigger. `You are not signed in to Microsoft Foundry` means that you must sign in. Messages that begin `Your sign-in to Microsoft Foundry has ended` or `The request to renew your sign-in to Microsoft Foundry was refused` call for the same step.
2. Run `/login` in Claude Code. If you use VS Code, run `claude auth login --organization-gateway` in a terminal instead.
3. Claude Code shows `Enter this code on the page` with a code. Enter that code on Microsoft's page in the browser.
4. Read the confirmation. Claude Code shows `Continue as` with the account that signed in. When Microsoft's token doesn't name the account, it asks `Did your browser just confirm that you approved this sign-in?` instead.
5. Select **Yes, continue** only if the account is yours or, where no account appears, only if you entered the code yourself. In any other case select **No, cancel**. That option is preselected, so pressing Enter alone cancels the sign-in.
6. In `claude auth login --organization-gateway`, type `y` and press Enter to continue, or press Enter alone to cancel.

Claude Code saves nothing until you confirm.

If you see `Microsoft Entra ID refused the sign-in (AADSTS7000218)`, the cause is in the Entra app registration. The `device-code` flow requires **Allow public client flows**, which has to be set to **Yes** under **Authentication** in that registration.